**Telling Claude Desktop on 3P which Identity Center region and account to use**

In-app AWS sign-in for Claude Desktop on 3P (the third-party inference deployment) needs to know two things about IAM Identity Center: its home region, and the AWS account that users are assigned to there. The account is identified by its 12-digit ID, which goes in `inferenceBedrockSsoAccountId`. The home region goes in `inferenceBedrockSsoRegion`. Version 1.6259.0 is the first to support these two string keys. A deployment on the Amazon Bedrock Mantle provider gains nothing from setting them, since Mantle ignores them.